Two kinds of request are among those that call for a particular component of roselabs' Deid plugin for Claude, according to that component's description. One is a user asking to work on whatever document is open in the Deid application, the Mac application the plugin requires. The other is a user asking to de-identify a file, swapping its names and personal information for placeholders, before working on it. The component meant for these requests is named deid, written in lowercase.